**Q: Just checking my notes: Pelanor's own staff use Claude internally too, beyond the product they sell. Correct?**

Correct. Pelanor sells a Claude-powered platform for understanding cloud costs, and Anthropic's case study on the company says its team also integrated Claude throughout its operations. Two Anthropic products are named. Pelanor had been using Claude.ai across the organization since launch. The case study also reports universal adoption of Claude Code across Pelanor's development team within days of Claude Code's release. The universal adoption claim covers the development team, while the Claude.ai usage is described as spanning the organization.